A chief executive has announced that his firm will reorganize its product around AI, and now asks how much of the work falls to leadership and how much to individual teams. monday.com's experience gives one answer. Orly Stern Izhaki, VP of Product, AI Works Platform at monday.com, said, "Adopting AI features is not the same as becoming an AI company." Izhaki's team then set out to reimagine monday completely, from a work management tool into a place where people and agents get work done together. The mandate for the transformation came from the top. Each team and each employee, however, had to translate that direction into concrete product choices and build their own agents.